**Q: I assumed the MCP Scientific Computing group was a working group already chartered to build a science extension. Is that right?**

Not quite. The Scientific Computing group of the Model Context Protocol (MCP) community is an Interest Group, and its mission is to gather use cases from research and industry practitioners. It studies those use cases to understand whether MCP has gaps that would justify developing an extension or improving the protocol. That work may lead to the formation of working groups, although such an outcome is a possibility and not a guarantee. If your lab or company has a workflow that MCP handles poorly, a description of it is the kind of input the MCP Scientific Computing Interest Group collects.